# Briefing: beta headers and access for the tunnel certificate resource

**Subject.** `anthropic_beta_tunnel_certificate` is the resource in the Anthropic Terraform provider (public beta) for a CA (certificate authority) certificate attached to a tunnel. This briefing covers which credentials it works with and which beta values it sends.

**Access.** The rules match those of the tunnel resource. The credentials and organizations that the API accepts for `anthropic_beta_tunnel` are the ones it accepts for `anthropic_beta_tunnel_certificate`.

**Inputs.** A configuration must supply two Strings, `tunnel_id` and `ca_certificate_pem`. Typically the first refers to the `id` of an `anthropic_beta_tunnel` resource and the second comes from a variable:

```terraform
tunnel_id          = anthropic_beta_tunnel.example_beta_tunnel.id
ca_certificate_pem = var.tunnel_ca_pem
```

The only optional argument is `betas`, a List of String.

**The `anthropic-beta` header.** Its values come from three places:

1. `mcp-tunnels-2026-06-22`, which is always sent.
2. The `betas` set on the provider.
3. The `betas` set on this resource, which are added to the other two.

**Editing the list.** When `betas` is the only thing that changes, Terraform updates the resource in place and does not destroy and re-create it.

**If a value is rejected.** The API may stop accepting an entry in the resource's `betas` list. In that case the remedy has two parts: fix the list, then run `terraform apply -refresh=false`.